Connecting a Microsoft Entra tenant to a Claude Enterprise organization and selecting labels to block can't be delegated through a custom role's Privacy admin permission. That permission reaches retention periods, data exports, and sharing settings, among others, but it stops short of this task. The feature in question is sensitivity labels, and its setup is reserved for Owners and Primary Owners.